**Catching up after the connection drops**

Chen's activity feed for a museum cataloguing project goes dark whenever the office Wi-Fi stutters. A Claude assistant spends many minutes sorting image files, and after each dropout the feed has a gap. She has considered restarting the whole job every time.

Because the job is a managed agent on Claude Platform, an agent loop running on Anthropic's infrastructure, the session's event history is stored on the server. A session is one run of the agent, and events are the messages flowing in and out of it. Recovery takes three steps:

1. Open a new event stream for the same session.
2. List the past events to see what was missed.
3. Skip any live event that the list already returned.

The list matters because a stream only delivers events that occur after it opens. The skip keeps Chen's feed from showing one event twice.